**Two Kinds of Reporting from Claude Desktop on 3P**

Claude Desktop on third-party (3P) mode is the Claude Desktop application configured to route model inference through a provider that the organization chooses, such as Amazon Bedrock, Google Cloud's Agent Platform, or Microsoft Foundry. Apart from inference traffic, the application can report to Anthropic in two distinct ways, and the two are easy to confuse.

The first is operational telemetry. It consists of crash reports and product analytics, it is on by default in Claude Desktop (3P mode included), and it carries no prompt or response content. An administrator can switch it off completely through managed configuration. If the organization is managed from the Enterprise Admin Console, the Anthropic-hosted console found under **Organization settings** on claude.ai, the telemetry can be disabled from that console instead.

The second is usage analytics, an option that an organization managed from the Enterprise Admin Console can turn on. Once it is turned on, each user's app reports three kinds of counts to Anthropic: sessions, tokens, and estimated cost. These reports exclude prompt, response, and file content. The organization's administrators can then view the sessions, tokens, and estimated cost for each individual user.

The two also begin from different positions. Operational telemetry flows unless someone disables it, whereas usage analytics is something a console-managed organization chooses to turn on.